Whether URL retrieval needs to be switched on depends on the Claude Platform product. A request that lists a `web_fetch` tool under `tools`, as in this Python SDK argument, belongs to the Messages API:

```python
tools=[{"type": "web_fetch_20260318", "name": "web_fetch"}]
```

If web fetch is instead already active by default as part of an agent toolset, and comes without `citations`, `cache_control` or `max_uses`, the product is Managed Agents.